Two of Diego's tools for a sales team overlap: one searches contacts and one fetches a single contact. He wants a model to pick the right one and to know how to get a second page of results.

The MCP TypeScript SDK v2 example in the mcp-builder skill (Anthropic's anthropics/skills repository) puts that guidance in the tool descriptions. The description of `example_search_users` reads:

```
Search Example users by name or email.

Returns one page of matches. When more matches exist, the result says so and gives next_offset; call again with that offset for the next page.

Examples:
  - "Find people on the marketing team" -> query="marketing"
  - "Look up john@acme.com" -> query="john@acme.com"
Use example_get_user instead when you already have a user ID.
```

It explains pagination, maps everyday requests to arguments, and redirects to the other tool. The companion description points back: "Get one Example user by ID. Use example_search_users to find IDs."